Organization-wide Legacy zero data retention (Legacy ZDR) on a customer-traffic organization passes to a new internal organization, the one for staff use of Claude, under one condition: the terms for Enterprise Frontier Safeguards (EFS, in beta) were accepted before that organization was created. Even then there's a wait. Requests sent from the new organization before Legacy ZDR is on there are retained. The company's other organizations aren't affected.